A developer building a recipe planner has the URL and an access token for a grocery partner's remote MCP server, which hosts tools for price and stock lookups. He wants to know where those values go so that Claude can call the tools itself.

The MCP connector (beta flag `mcp-client-2025-11-20`) on the Claude Messages API needs two parameters together. `mcp_servers` is an array of connection definitions, each holding `type` set to `"url"`, the `url`, a `name` and an optional `authorization_token`. `tools` must include an `mcp_toolset` entry that points to the server by that name. In Python:

```python
client.beta.messages.create(
    model="claude-opus-5-6", max_tokens=1024,
    betas=["mcp-client-2025-11-20"],
    mcp_servers=[{"type": "url", "url": "https://example/sse",
                  "name": "grocery", "authorization_token": token}],
    tools=[{"type": "mcp_toolset", "mcp_server_name": "grocery"}],
    messages=[{"role": "user", "content": "Price the ingredients for lasagna."}],
)
```

Here `token` holds the partner's access token, and the field can be left out when no token is needed.